At `prompt.compose`, Claude Code's sec-default mod continues past the user tier, where a person's installed plugins sit. The system prompt's list of sections is then what the organization's tiers, the built-ins and the engine's own composition make it. A person's plugin cannot drop, reorder or rewrite a section, change the facts the list is composed from, or answer a list of its own in its place. The engine raises `prompt.compose` only when some loaded plugin hooks it, so every render of the system prompt runs the chain where sec-default is seated.